Whenever Kwame wants a change to his morning summary, such as a shorter task list or more detail on one thread, he opens a fresh session and retypes the whole request. As a nonprofit program manager with little spare time, he finds the repetition tiresome.

In Cowork, the workspace in Claude that builds briefings from connected tools like Slack and Notion, the better approach is to iterate in the same conversation. The first briefing request establishes context, and follow-up prompts can refine the result without re-querying everything.

So Kwame stays in the conversation where the briefing appeared and types his adjustment there. He might ask for more on one dashboard alert, request a draft reply to a thread, or ask for all mentions of a particular project.